**The two triggers of `Refusing to execute batch script`**

`Refusing to execute batch script` appears in the Python Claude Agent SDK on Windows in two cases. In the first, `cli_path` is set to a `.bat` or `.cmd` file, such as npm's shim:

```python
ClaudeAgentOptions(cli_path="C:\\Users\\you\\AppData\\Roaming\\npm\\claude.cmd")
```

In the second, the install has neither a bundled nor a native `claude.exe`. An example is a source install on ARM64 Windows where the only `claude` on `PATH` is the npm shim.